# Upgrade notes: when three Claude Code configuration warnings appeared

A settings file that produced no complaints on an older Claude Code version may trigger warnings on a newer one. This table shows what earlier versions did with three kinds of configuration.

| Configuration | Earlier behavior |
| :- | :- |
| `Bash` allow rule with `*` before the rest of the command, such as `Bash(git * main)` | Before v2.1.246, the rule was accepted without a warning. |
| Unrecognized `crossSessionInbound` value, meaning anything other than `"accept"`, `"hold"`, or `"refuse"` | Before v2.1.248, the value was ignored without a warning. |
| Whole Bash tool denied on Windows with Git Bash installed | Before v2.1.287, the PowerShell tool was turned off too, and nothing was printed. |

In the last case the behavior is older than the message. Seeing "Denying Bash also turns off the PowerShell tool" after an upgrade means Claude Code now reports something it already did.

**The v2.1.305 boundary for interactive sessions.** Two of these warnings changed location:

- Before v2.1.305, an interactive session printed the full wildcard warning on stderr. From that version on, the full text goes to the debug log and a short row appears below the startup banner, for example `⚠ Allow rule Bash(git -C * status *) allows any option at its * · use an exact value`. Running `/permissions` and selecting the rule shows where it is defined.
- Before v2.1.305, an interactive session printed the PowerShell warning on stderr at startup, as non-interactive mode with text output does. From that version on, an interactive session writes it only to the debug log.